**Q: We host our own Managed Agents sandbox behind a strict firewall. That covers outbound traffic and MCP servers too, right?**

Only the first half is right. In Claude Managed Agents (beta), the environment's `limited` networking, which restricts the sandbox to listed hosts, applies to cloud environments. For a self-hosted sandbox, your own firewall is the correct place to set equivalent limits on the sandbox's traffic.

MCP servers fall outside that firewall: it places no limit on the MCP servers an agent declares. Review them yourself, and check two places when you do. One is the agent's own declared servers, and the other is any servers your application sets for an individual session.